An organization on Claude's Enterprise plan may ask whether customer-managed encryption keys, OpenTelemetry audit export, and the Compliance API reach Claude's sidebar in Google Docs, Sheets, and Slides. According to Anthropic's announcement of October 6, 2026, on Enterprise all three do. The sidebar is provided by the add-on called Claude for Google Workspace, which was then in public beta.